**Routing requests across several Claude models, with Korean users in the mix**

*Our backend sends simple tickets to `claude-haiku-5-5` and harder ones to `claude-opus-5-6`. Korean customers join next month. Should the router force their traffic onto one designated "international" model?*

Your router needs no such rule for the sake of language support. Multilingual support, meaning input and output in languages other than English, is available on every Claude model, so `claude-haiku-5-5` and `claude-opus-5-6` can both take Korean tickets.

Quality still varies by language. On the Global-MMLU benchmark (zero-shot, adaptive thinking at `max` effort), Claude Haiku 5.5 reaches 97.0% of its own English score in Korean, and Claude Opus 5.6 reaches 99.0% of its own. Those percentages compare languages within one model and don't rank the two models, so test both routes with Korean tickets.